Choosing which parts of Zoom's pre-built video chat interface appear, for instance video, audio and chat, is done in the config that is passed to `uitoolkit.joinSession`. In the Zoom Video SDK UI Toolkit, the field that switches those components on or off is `featuresOptions`. The React example from the Zoom plugin in Anthropic's knowledge-work-plugins repository enables five components this way:

```javascript
featuresOptions: {
  video: true,
  audio: true,
  chat: true,
  users: true,
  leave: true,
},
```